**My telemetry destination test on the Claude API came back as a failure. How do I tell whether my server rejected the span or was never reached properly?**

Read the `error` string inside `result`. It describes why the test span was not delivered, and it includes the HTTP status code whenever the destination returned one. Example messages are `HTTP error (status 403)`, `timeout` and `TLS failure`. A status code in the message, as in the first example, means your destination did respond, but with something other than 2xx.

The message has the same form as the destination's `delivery_health.last_error`, so it will look familiar if you already read that field. The test itself doesn't change `delivery_health`.